**Which workarounds survive the move off a thinking budget?**

Agent code for the Claude API may contain two guards: one making sure the final assistant turn begins with a thinking block, and one avoiding forced tool use because it returns an error. Both reflect extended thinking's rules. After migration, the first guard is unnecessary, as any block type can lead that turn. The second needs a per-model check before removal, since forced tool use then depends on the model. These are the rules of adaptive thinking, set with `thinking.type` of `"adaptive"`.